An administrator on Claude Platform on AWS can't configure rate limits for individual workspaces, and can't put a spend limit on the default workspace either. On Claude Models on Google Cloud (Anthropic managed), the default workspace likewise takes no spend limit. Both gaps are platform exceptions to workspace limits, the feature that lets a Claude API organization set spend and rate limits for each workspace to prevent overuse.